Technical capability alone does not make a team of humans and AI agents succeed, in Anthropic's view; such a team also needs shared norms and specific ways of working. Anthropic stated this after what it described as testing, over the last several months, of the technology that human-agent teams require. The account appears in its June 24, 2026 article "Building effective human-agent teams."